**Q: We already capture camera frames with the Zoom Windows Meeting SDK and now need what people are screen sharing. Am I right that the shared content comes through the same frame callback?**

You are. Screen share raw data is captured separately from camera video, but it uses the same `IZoomSDKRendererDelegate::onRawDataFrameReceived()` callback. What changes is the data type in the subscription. The Zoom plugin's raw video capture guide passes `RAW_DATA_TYPE_SHARE` where camera capture would use `RAW_DATA_TYPE_VIDEO`:

```cpp
// Subscribe to share data instead of video
videoHelper->subscribe(userId, RAW_DATA_TYPE_SHARE);
```

With that subscription, the frames arriving in the callback contain share content instead of camera video.